The `programs` field appears on a Claude Platform user profile when a platform retrieves it, and it reports which Anthropic programs apply to that end customer's profile. Each program has its own key, for example `cyber` or `efs`, the latter standing for Enterprise Frontier Safeguards. An abbreviated example:

```json
{
  "programs": {
    "cyber": { "status": "active" },
    "efs": null
  }
}
```

The C# and Go SDKs capitalize these names as `Programs`, `Cyber` and `Efs`.